`codacy-code-review` is the skill in the Codacy plugin for Claude Code that enriches pull request code reviews with Codacy data. The data covers four areas: quality issues, security findings, coverage, and duplication. Its description says to use it whenever the user asks to review a PR (pull request) or to check what a pull request introduced.